Purchase orders on Mercado Público can be viewed from two sides, as orders a company receives or as orders an agency issues. Both can be consulted from Claude through the Masnet plugin for Chilean public procurement, for instance when a person asks how many of their orders arrived. The skill that handles these lookups is masnet-ordenes-de-compra.